In the support scenario worked through by the Zoom plugin for Claude (anthropics/knowledge-work-plugins, customer support co-browsing guide), the agent is able to highlight fields on the customer's form, while the customer has no annotation ability. This split is configured on the customer page, in the settings handed to the Zoom Cobrowse SDK at initialization. Shown without the guide's masking option, the two responsible settings are these:

```javascript
const settings = {
  allowAgentAnnotation: true,
  allowCustomerAnnotation: false
};
```